A platform lead reviewing plugins for her team saw that one command deletes a file, and she asked how much it was permitted to touch.

The command was `cancel-ralph.md` in the Ralph Loop plugin for Claude Code, which ends a loop that keeps re-feeding Claude one prompt. Its frontmatter, the settings block at the top of the file, answers her question:

```yaml
---
description: "Cancel active Ralph Loop"
allowed-tools: ["Bash(test -f .claude/ralph-loop.local.md:*)", "Bash(rm .claude/ralph-loop.local.md)", "Read(.claude/ralph-loop.local.md)"]
hide-from-slash-command-tool: "true"
---
```

The `allowed-tools` list has three entries, and each names the same file, `.claude/ralph-loop.local.md`. They match the command's steps: a Bash test for the file's existence, a Read to get the iteration number, and a Bash `rm` to remove it. The frontmatter also sets `hide-from-slash-command-tool` to the string `"true"`.